**`purview_blocked_sensitivity_labels`**

This setting in the Compliance API's effective organization settings response (GET `/v1/compliance/organizations/{organization_id}/settings`) holds the organization's own list of blocked Microsoft Purview sensitivity labels. Each entry has `entra_tenant_id`, the Microsoft Entra tenant that the label belongs to, and `label_id`, the label's ID in Purview. The list leaves out labels blocked for the same tenant in another way, for instance by another organization. Where label blocking is not available, a listed label may not actually be blocked.

```json
{
  "name": "purview_blocked_sensitivity_labels",
  "type": "purview_blocked_sensitivity_labels",
  "value": [
    { "entra_tenant_id": "entra_tenant_id", "label_id": "label_id" }
  ]
}
```